A provisioning script for a theater's script-formatting agent points the agent process at `/srv/scripts-agent` on a brand-new server, trusting that the folder will appear on first launch. Nothing in the script creates it.

With the `ant` CLI worker for self-hosted Claude Managed Agents (beta, header `managed-agents-2026-04-01`), that folder is the value of `--workdir`, and it must exist before the worker starts. The fix is to create it first:

```bash
mkdir -p /srv/scripts-agent
ant beta:worker poll --workdir /srv/scripts-agent
```

This assumes `ANTHROPIC_ENVIRONMENT_ID` and `ANTHROPIC_ENVIRONMENT_KEY` are set on the server. The directory has two uses. The worker downloads the agent's skills there, under `<workdir>/skills/<name>/`, and the agent's tools read and write their files there. Omitting the flag means `.`, the current directory. When the directory is something other than `/workspace`, update the agent's system prompt so Claude can locate the skill files.